**Q: Two kinds of typo in `strictPluginOnlyCustomization`: wrong type entirely, or a misspelled name in the array. Same result in Claude Code?**

They go in opposite directions on Claude Code v2.1.282 or later. If the managed value is neither a boolean nor an array, Claude Code treats it as `true`, which locks all four surfaces the setting covers. If the value is an array and one entry isn't a surface name that your version recognizes, that entry locks nothing.

The second mistake is the easier one to miss, because the surface you meant to lock isn't locked by that entry. Claude Code shows a status note counting unrecognized entries so administrators can check them for typos.